**Google Tag Manager by Markifact: an overview**

Google Tag Manager by Markifact is a plugin for Claude, offered in the plugin marketplace on claude.com. Its listing states the purpose in one sentence: "Audit, build and publish Google Tag Manager in Claude." Markifact makes the plugin, and the marketplace files it under two categories, Marketing and APIs.

**What it does**

The listing credits the work to what it calls Markifact's Google Tag Manager MCP. By the listing's account, that MCP does four kinds of work:

- It reviews containers.
- It creates and updates tags, triggers and variables.
- It previews workspaces.
- It publishes versions.

This coverage extends to web containers and server containers alike. The listing adds a condition that applies to all modifications: "Every change waits for your approval."

**What it contains**

Three components come with the plugin. The first is a connector named Markifact, which connects to `api.markifact.com`. The other two are skills, named `getting-started` and `google-tag-manager`.

**Developer tier**

Each of these details sits alongside a developer tier, and this plugin's tier is Verified. The marketplace defines the label by reference to the developer: Verified plugins come from developers whose identity Anthropic has verified. For this plugin, the developer in question is Markifact.